Before a pilot begins, a solutions analyst has to write down every action that Claude would be offered once it is connected to the company's iManage content. A general description will not do, because his manager wants exact names and a count.

The iManage Work listing in the Claude marketplace gives them. The iManage Work Connector for MCP, which connects governed iManage content to Claude, provides 14 tools:

```
download_document
fetch
get_container_children
get_document_profile
get_document_versions
get_libraries
get_recent_documents
get_recent_workspaces
get_rows_from_csv_document
get_user_information
get_workspace_profile
get_workspace_templates
search
search_workspaces
```

Ten of the names begin with `get_`. Two are search tools, `search` and `search_workspaces`, and the remaining two are `download_document` and `fetch`. The analyst can copy this list into his write-up as the connector's tool set.